Claude Tag read-only mode, the organization setting that limits manual changes in claude.ai and Slack, cannot be read or changed through the Claude Tag API (beta, Claude Enterprise organizations only). No endpoint exposes it. To see whether the mode is on, or to turn it off, an organization owner uses claude.ai, on the **Advanced** tab of Claude Tag's **Slack** page.